# Interview practice: defending a tool design for a Claude API agent

These prompts suit an engineer preparing to discuss agents built on the Claude API. Each comes with a strong answer.

**"Who enforces the approval policy in your agent?"**
My harness does. That is the code that handles the tool calls Claude emits. Claude has no knowledge of my application's security boundary, its approval rules or its user interface, so enforcement happens where the calls are executed. What my code can enforce depends on the shape in which those calls arrive.

**"What does a dedicated tool give you that you lacked before?"**
It gives me a hook for one action, with typed arguments in place of a free-form shell command. From there I can intercept the action, gate it, render it or audit it.

**"A user edits a file while the agent is working on it. How do you prevent an overwrite?"**
I route writes through a dedicated `edit` tool with a staleness check. If the file has changed since Claude last read it, the tool refuses the write. A bash tool cannot hold that invariant, so writes that need this protection should be promoted out of bash.

**"Your bash-only agent runs every command in sequence. Is that a bug?"**
It is the required behavior for that design. A `grep` is safe to run in parallel and a `git push` is not, yet through bash both are opaque command strings. Since the harness cannot distinguish them, serializing is its only safe option.

**What interviewers listen for.** Good answers tie each requirement to something the harness must see in the call, and they name the tool shape that exposes it.